One workspace at a bakery chain serves two jobs on two different Claude models: a supplier-negotiation agent and a shift-note formatter. The developer wants safeguards for the agent alone and assumes she can pick its model from a list.

Enterprise Frontier Safeguards (EFS), in beta on Claude Models on Google Cloud (Anthropic managed), has no such scope. Once it is on for a workspace, every request to every model in that workspace falls under it. The workspace is therefore the dividing line. She moves the negotiation agent's traffic into a workspace of its own, has an Organization Admin turn on EFS there in the Claude Console, and leaves the formatter where EFS is off. The safeguarded workspace can't be the Default Workspace, which can't use EFS at all. She should settle the split first, since some setup choices can't be undone.